**`SDKRateLimitEvent` (Claude Agent SDK, TypeScript)**

`SDKRateLimitEvent` is emitted when a TypeScript Agent SDK session encounters a rate limit. Its `type` is `"rate_limit_event"`, and it has no `subtype`. The details sit in `rate_limit_info`, where `status` is the one required field and takes the value `"allowed"`, `"allowed_warning"`, or `"rejected"`. Every other field in that object, including the numbers `resetsAt` and `utilization`, is optional.

```typescript
type SDKRateLimitEvent = {
  type: "rate_limit_event";
  rate_limit_info: {
    status: "allowed" | "allowed_warning" | "rejected";
    resetsAt?: number;
    utilization?: number;
    errorCode?: "credits_required";
    canUserPurchaseCredits?: boolean;
    hasChargeableSavedPaymentMethod?: boolean;
    overageEnabled?: boolean;
  };
  uuid: UUID;
  session_id: string;
};
```